**Worked example: one custom tool and one MCP server in Claude Managed Agents**

Suppose an agent must report the weather and also work with Linear. The weather lookup is your own code, so it becomes a custom tool. Linear is reached through MCP (Model Context Protocol), whose servers expose standardized third-party capabilities such as Asana, GitHub and Linear.

```json
{
  "mcp_servers": [
    { "type": "url", "name": "linear", "url": "https://mcp.linear.app/mcp" }
  ],
  "tools": [
    {
      "type": "custom",
      "name": "get_weather",
      "description": "Fetch current weather for a city.",
      "input_schema": {
        "type": "object",
        "properties": {
          "city": { "type": "string", "description": "City name" }
        },
        "required": ["city"]
      },
      "permission_policy": { "type": "auto" }
    },
    { "type": "mcp_toolset", "mcp_server_name": "linear" }
  ]
}
```

The custom entry sits in `tools` with `type: "custom"`, a `name`, a `description`, an `input_schema` describing its arguments, and `permission_policy` written as an object. The name `get_weather` is valid because it doesn't start with `mcp__` or `ant__` and doesn't collide with a built-in agent tool. Breaking either rule produces a 400.

The server entry has three required fields. `type` is `"url"`, `name` must be unique, and `url` is the server's endpoint, which uses the Streamable HTTP transport. The `mcp_toolset` entry grants access by repeating that name in `mcp_server_name`.

Nothing here authenticates to Linear, and nothing could: `mcp_servers` has no auth field. The OAuth credentials live in a vault, Anthropic's managed credential store, which leaves this reusable agent definition free of secrets.